**Q: I thought Claude Code pulled in plugin dependencies from any marketplace automatically. Why am I told the marketplace "is not in the allowlist"?**

Cross-marketplace resolution is off by default in Claude Code. When a plugin's dependency lives in a different marketplace, you get `Dependency "<dep>" (required by <plugin>) is in marketplace "<marketplace>", which is not in the allowlist`.

Install the dependency yourself, at the same scope as the plugin that needs it. In your shell, run the install command and add the `--scope` value you're installing the plugin at:

```shell
claude plugin install <dep>@<marketplace> --scope <scope>
```

Once the dependency is installed at that scope, retry the install of the original plugin.